**Three delegate protocols in the Zoom Contact Center iOS SDK**

Three protocols fall under the heading "Delegate Protocols" in the iOS reference map that the partner-built Zoom plugin for Claude keeps for the Zoom Contact Center iOS SDK, in Anthropic's knowledge-work-plugins repository. Every one of them has a name ending in `Delegate`. Anyone searching the map for the app lifecycle entry should type "Lifecyle", because that is how the map spells it. The protocols are `ZoomCCServiceDelegate`, `ZoomCCChatServiceDelegate` and `ZoomCCAppLifecyleDelegate`.

```
ZoomCCServiceDelegate
ZoomCCChatServiceDelegate
ZoomCCAppLifecyleDelegate
```